**What a verified organization gains on Bedrock**

Organizations that Anthropic has verified, for instance through the Cyber Verification Program, can use two models on Amazon Bedrock that are closed to others. The first is called with a `global`, `us` or `eu` prefix in front of `anthropic.claude-mythos-5-2`. The second is called with `global` or `us` in front of `anthropic.claude-mythos-5-1`. These limited-availability models are Claude Mythos 5.2 and Claude Mythos 5.1, respectively.